**`wl-clipboard` and `xclip` in the Linux Ctrl+V message**

`wl-clipboard` and `xclip` are the two packages that Claude Code's Ctrl+V message on Linux can name. Version 2.1.332, released November 25, 2026, improved that message so that it says which package to install when images can't be read from the clipboard. The improvement was specific to Linux.